A logistics company sells route-planning software that some customers run on AWS, some on Google Cloud and others on Microsoft's cloud. The backend needs Claude to return delivery stops in a fixed JSON shape, and the lead engineer wonders whether each cloud will need its own hand-written repair code for malformed replies.

Structured outputs, the Claude Platform feature that constrains Claude's output to a JSON schema, is offered across those clouds. Its status is stable on each of these platforms:

- Claude API
- Amazon Bedrock
- Amazon Bedrock (bedrock-runtime)
- Claude Platform on AWS
- Claude Models on Google Cloud (Anthropic managed)
- Claude Models on Google Cloud (Google managed)
- Microsoft Foundry

The engineer can plan around a stable feature for all three customer groups. The model version still matters: Claude Mythos Preview and models numbered 5.5 or lower differ from later models in responses, schema rules, complexity limits and schema caching.